**Something on the path logs traffic between Anthropic and our proxy. Would those logs contain our MCP payloads?** I'm curious because the MCP tunnel for Claude Enterprise crosses Anthropic's CDN, which seems like it would see everything.

Not on that hop. The tunnel's TLS session encrypts requests from Anthropic to your proxy, so a system that only forwards or logs them, the content delivery network (CDN) included, can't read the requests or the credentials inside them there. The session also protects against networks and systems in between changing MCP payloads. The CDN does have a different view earlier in the path: between a member's app and Anthropic, it can read tool arguments and results, and the tunnel's TLS session doesn't prevent that.